Having finished connecting Claude Desktop to his studio's third-party inference provider, Oren is about to pass the Mac to a designer. An extra menu that he switched on during setup still sits in the menu bar, and he would like it gone.

That menu belongs to Developer mode, which Claude Desktop controls through a config file. Oren chooses **Developer → Open Developer Config File** and finds this entry in the file that opens:

```json
"allowDevTools": true
```

He changes the value to `false` and saves the file:

```json
"allowDevTools": false
```

Deleting the file is an alternative to editing it. After either action, he quits Claude Desktop and reopens it. The **Developer** menu is gone on the next launch.